**Is the Rust SDK for the Claude API stable? And where can I see every method it has?**

The Claude API Rust SDK, published as the `anthropic` crate, is in beta. That means a minor release, such as the step from 0.1 to 0.2, can change its interface, so code written for one minor version may need edits on the next.

For a method list, look at the copy on your own machine. Once the crate is installed, its source sits under `~/.cargo/registry/src/`. Inside it, `api.md` lists every method, and the `examples/` directory holds complete programs that you can read from start to finish.